Answers typed into a Claude Academy exercise within a conversation are not saved and are not passed to Claude or to the Claude Academy connector. Other information does travel. Claude learns which lesson was opened, or at times receives a message written on the user's behalf asking it to teach that lesson. The connector gets requests naming the page path and the needed images or exercise code, logged the same way as tool calls, and some apps have the browser fetch images and fonts straight from academy.claude.com. This is the data flow of the connector's interactive card.